Carla manages a research group's scraping jobs. When a job asks for a page that her rules forbid, she wants it to receive a clear error with a short explanation, and she wants the remote site never to be contacted.

With `srt-proxy`, the HTTP proxy of Anthropic Sandbox Runtime, her rules run in a separate process called the decider, which answers each request with a verdict. A `deny` verdict does what she wants:

```json
{"t":"verdict","id":7,"action":"deny","status":451,"reason":"not here"}
```

The proxy answers the client with `status`, which must be from 400 to 599, and with `reason`, which is optional. Nothing is dialled, so no connection to the remote site is made for that request. If Carla has no explanation to give, her decider leaves `reason` out, since the protocol does not accept optional fields sent empty.